The non-streaming fallback is the request mode Claude Code falls back to when streaming fails. Version 2.1.83 raised its token cap from 21k to 64k and its local timeout from 120s to 300s, so that fallback requests are less likely to be truncated. The release also added an environment variable, `CLAUDE_CODE_DISABLE_NONSTREAMING_FALLBACK`, which disables the fallback.